**Doesn't a manual resume override automatic pause?**

*I've been telling my on-call team that once an admin resumes a flagged agent by hand, it stays up. We use risk detection on self-hosted Claude Managed Agents.*

That guidance needs correcting. Resuming lets new sessions start and lets stopped sessions continue at their next message, but it doesn't guarantee that the agent keeps running. When automatic pause is turned on in risk detection, the next check can pause the agent again.

Another pause has the usual effects: it stops running sessions, blocks new ones, and ends the sandboxes of all the agent's sessions. The intended order is to pause, apply the fix, update the existing sessions, and only then click **Resume** and confirm with **Resume agent**.